In extended thinking on the Claude API, `budget_tokens` has an upper bound set by `max_tokens`: it must be strictly smaller. A request where `budget_tokens` >= `max_tokens` returns a 400 validation error. The parameter appears in this shape:

```
thinking: {type: "enabled", budget_tokens: N}
```

That shape is removed on Claude Opus 5.6, Claude Sonnet 5.6, Claude Opus 5.5, Claude Opus 5, Fable 5/5.1/5.2, Opus 4.8 and Opus 4.7. Sending it to those models returns 400, and `thinking: {type: "adaptive"}` is used instead.